**Briefing: where customer-inquiry-intake sits in the RFQ-to-quote chain**

*Position.* In the Claude for Manufacturing plugin, customer-inquiry-intake is step 1 of Chain 1, named RFQ to quote. An RFQ, or request for quotation, is a customer's request for a price and delivery date. The skill feeds `data-consolidate` and then `quote-build`. The metric attached to it is quote turnaround.

*Boundary.* Intake stops short of costing. If someone asks for machine hours or a price at this stage, the skill tells Claude not to estimate them and to say that this is `quote-build`'s step, which comes after the bid is confirmed. An estimator who asks what a newly arrived job will cost should therefore expect to be pointed further down the chain instead of receiving a figure.

*Pacing.* The chain is not completed in a single sitting. The skill's steps 1–6 take place when the RFQ arrives, and the work then pauses until the customer answers the open questions. The skill describes that pause as often days long and usually the longest single stretch in quote turnaround. For that reason the inquiry is handled as resumable state and not as one pass. Answers come back in at step 2, where fields are extracted, and the bid/no-bid recommendation is scored again.

*Setup.* No connector is required to begin. The skill works from a pasted email and an uploaded PDF. Where Microsoft 365 is not available, the RFQ is simply pasted or uploaded, and the extraction is the same as it would otherwise be.